**Unfinished blocks in a Claude stream**

A streamed block from the beta Claude Messages API can end unfinished, either because the response stopped or because a fallback model took over. Such a block is omitted from `content`, and any `fallback` block coming after it shares its `index`. A client must neither execute an unfinished `tool_use` block nor parse the input of an unfinished `tool_use`, `server_tool_use` or `mcp_tool_use` block. The signal is the optional `incomplete` boolean on `content_block_stop`: `true` for an omitted block, `false` for one included in `content`.